**`/mcp` Reconnect after a sleep or clock-change timeout**

In an interactive Claude Code session, `/mcp` lets you select an MCP (Model Context Protocol) server and choose **Reconnect**. Use it after the message `MCP server "<name>" connection timed out. Your computer went to sleep or its clock changed while connecting.` Keep the computer awake until the new attempt finishes. A successful connection means nothing needs fixing.